Priya maintains a release script at a logistics company on Claude Enterprise. It uploads an internal plugin, reads the scan verdict from the response, and crashes when the verdict is empty. She can't tell whether the check is still running or has failed.

The Plugin object returned by the Plugins API's Create Plugin endpoint, `POST /v1/organizations/plugins`, answers this in `content_scan.status`. The value is `processing` while a scan runs, `completed` when the scan ran to completion, and `errored` when it could not run. The verdict, `assessment`, is set only when `status` is `completed`, so her script should read `status` first. It should also allow for `content_scan` being null, which means the served version has not been scanned.

```json
"content_scan": {
  "assessment": "pass",
  "reason": null,
  "status": "completed"
}
```

The Plugins API is not available to Claude Console organizations or to organizations with HIPAA readiness enabled.